**What is Chain 5 in Claude for Manufacturing, and how is it measured?**

Chain 5 is the `supplier-escape-to-alternate-source` skill, whose members are `ncr-writeup`, `root-cause-capa` and `supplier-quote-request`. It has two metrics. Escape response time belongs to `ncr-writeup`; an escape is detected when containment first places parts at or past a customer. The other metric, time from escape to alternate-source RFQ (request for quotation) issued, is owned in two segments. Detection and investigation belong to `ncr-writeup` and `root-cause-capa`, while the sourcing handoff belongs to `supplier-quote-request`.